An Enterprise Admin Console deployment of Claude Desktop 3P expects each user to have their own computer login. Members who share a computer login see each other's conversations in Claude Desktop. Administrators should confirm that logins are separate while preparing devices, before the first user signs in to the organization whose settings Anthropic hosts.